Is a wildcard such as `arn:aws:iam::123456789012:role/*` a good starting point for federating AWS into the Claude API? It is not, unless several IAM roles really should share one Anthropic service account. When a single role does the work, a Workload Identity Federation (WIF) rule should match that role's exact ARN. The federation rule field that holds either value is `subject_prefix`.